**The Claude Code egress path with no event of its own**

Most routes that can move session content off a machine have matching OpenTelemetry events in Claude Code, such as `mcp_server_connection` for MCP servers or `plugin_loaded` for plugins. Remote Control is the exception, and a security team writing detection rules has no dedicated event to query for it. The control available to an administrator lives in managed settings, under the key `disableRemoteControl`.